While scripting file uploads from his terminal, a freelance developer notices behaviour that looks like a security flaw in the tool he is using. He reproduces it several times, confirms that it is real, and wants to know where to send the details.

He is working with `ant`, the official command-line interface for the Claude Platform, whose code lives in the anthropics/anthropic-cli repository on GitHub. The repository's security policy, SECURITY.md, says that Anthropic's security program is managed on HackerOne. Anthropic asks that any validated vulnerability in this functionality be reported through the HackerOne submission form, at this address:

https://hackerone.com/4f1f16ba-10d3-4d09-9ecc-c721aad90f24/embedded_submissions/new

The request concerns validated vulnerabilities, and since he has confirmed his finding, it fits. His next step is to open the form and submit the report there, because HackerOne is where Anthropic manages the program.